**We keep a hand-edited table of model limits in our code, and I'm tired of updating it. Can the app just ask Claude Platform what Claude Sonnet 5.5 supports?**

Yes, use the Models API. It lets you query a Claude model's limits and capabilities programmatically, and that includes Claude Sonnet 5.5, whose model ID on the Claude API is `claude-sonnet-5-5`.

That fits your case: your application can look the information up in code instead of depending on values someone typed in. It also helps with planning ahead, since Claude Sonnet 5.5 is a legacy model and Claude Sonnet 5.6 is the current Sonnet. Logic that queries the Models API needs no manual table edit when you change models.